A regression suite for a slogan-brainstorming tool was calibrated in early May 2025. The team never set any sampling options, yet they want later runs to use exactly the settings of that baseline.

One default moved under them. On May 22, 2025, the default value of `top_p`, the nucleus sampling parameter in the Claude Messages API, changed from 0.999 to 0.99 for all models. Anthropic made the change to increase answer quality and decrease tool errors. Setting the parameter explicitly reverted it:

```json
"top_p": 0.999
```

From the same date, requests with extended thinking enabled could set `top_p` to values between 0.95 and 1, a range that includes both the old and the new default. One later limit matters if the team switches models: Claude Opus 4.1, launched August 5, 2025, accepted `temperature` or `top_p`, but not both.